# Parameter types compared with resolved types in Claude Managed Agents

Several settings in the beta Claude Managed Agents API come as a pair of types, one whose name ends in `Params` and one without that suffix. Three pairs show how the two forms relate.

| Setting | Parameter type | Counterpart |
|---|---|---|
| Execution identity | `BetaManagedAgentsExecutionIdentityParams` | `BetaManagedAgentsExecutionIdentity` |
| One MCP tool | `BetaManagedAgentsMCPToolConfigParams` | `BetaManagedAgentsMCPToolConfig` |
| Advisor | `BetaManagedAgentsMultiagentAdvisorParams` | `BetaManagedAgentsMultiagentAdvisor` |

**Execution identity.** This setting is the execution principal for runs of an agent. The parameter form is `service_account`, which is the default, or `aws_role`. API responses return the principal as either a `BetaManagedAgentsAWSRoleExecutionIdentity` or a `BetaManagedAgentsServiceAccountExecutionIdentity`.

**One MCP tool.** For a tool from an MCP (Model Context Protocol) server, the parameter type is a configuration override. It requires only `name`, a string of 1-128 characters that identifies the tool. The fields `enabled` and `permission_policy` are optional, may be null, and override the `default_config` setting for that tool. The counterpart is the resolved configuration, in which `enabled` (boolean), `name` (string) and `permission_policy` are all listed without an optional marker.

**Advisor.** Both advisor types carry the same meaning: whether the session's primary thread can consult an advisor model. Each is a choice between an enabled variant and a disabled variant. The parameter variants are `BetaManagedAgentsMultiagentAdvisorEnabledParams` and `BetaManagedAgentsMultiagentAdvisorDisabledParams`, while the other pair is `BetaManagedAgentsMultiagentAdvisorEnabled` and `BetaManagedAgentsMultiagentAdvisorDisabled`.